Staging and production of a marathon-registration helper both broke after a settings cleanup, in different ways. Staging dies at startup, while production starts cleanly and then gets a 403 on its first call to Claude.

The TypeScript app uses `new AnthropicAws()` from `@anthropic-ai/aws-sdk` to reach Claude Platform on AWS. There, the workspace ID (`workspace_id`, or `ANTHROPIC_AWS_WORKSPACE_ID` in the environment) routes requests to your Claude workspace, and its two failure modes look different.

A missing workspace ID throws when the client is constructed, and no request is sent. That fits staging, although a missing region throws at the same point and is worth checking too. A 403 means the request reached the server, and a wrong workspace ID is one cause to check. That fits production. If production's ID proves correct, look for a missing IAM action on the calling principal.